Model Garden and an option labeled **Anthropic managed** are the two places to look for Claude in the Google Cloud console. The labeled option is Claude Models on Google Cloud (Anthropic managed). The Claude models in Model Garden are Claude Models on Google Cloud (Google managed), and using that offering requires the Agent Platform API to be enabled on your project. Its service name is `aiplatform.googleapis.com`.